Circuit-board layouts are dense, so an electronics startup expects Claude to look closely at its desktop layout editor. The developer saves each capture to disk and answers Claude with the text `/tmp/shot_12.png`, which leaves Claude with a file name and no view of the board.

In the computer use toolset (`computer_toolset_20260801`) on the Messages API, results for the `screenshot` and `zoom` members return an image. It goes inside the `content` of the `tool_result`:

```json
{
  "type": "tool_result",
  "tool_use_id": "toolu_01Xf5W1sD8Q9aBcJ7kLmN2pQ",
  "toolset_name": "computer",
  "content": [
    { "type": "image",
      "source": { "type": "base64", "media_type": "image/png", "data": "iVBORw0KGgo..." } }
  ]
}
```

Those two members are the only ones that need an image. For the others, such as `left_click` and `type`, a short text acknowledgment like `OK` is enough, and `cursor_position` reports its coordinates as text.